Just-in-time (JIT) provisioning and directory sync (SCIM) are the two paths by which members arrive in a Claude Enterprise organization. Both run through the company's identity provider. JIT creates a member the first time that person signs in. SCIM works ahead of time, pushing members and their group memberships from the company directory into the organization.